**Q: Names, please. What CSAM detection services can a developer on Anthropic's API look at?**

Anthropic's child safety guidance for developers names two examples of services for detecting and blocking child sexual abuse material (CSAM). Thorn's Safer is a widely deployed option that provides hash-matching against known CSAM, plus classifiers for novel material and for grooming signals. The Internet Watch Foundation (IWF) offers a suite of services for detecting, blocking and responding to CSAM, including hash lists and a URL blocklist; these are offered to its member companies. Several providers work in this area, and Anthropic neither endorses these two nor requires any specific vendor.